Lena is a front-end developer wiring a chat window to a research agent. Her code guesses that the agent has finished whenever a few seconds pass without output, and it sometimes cuts off an answer in the middle of a search.

The hosted server in the Claude Cookbook's "Hosting your agent" notebook, which wraps a Python Claude Agent SDK agent, marks the end explicitly. Each SDK message is streamed as `event: message` with a JSON `data:` payload. A system `init` message comes first, then assistant messages (thinking, tool calls such as `WebSearch`, and text), then a result message. The stream closes with `event: done` and an empty `data:`. Shortened, a turn looks like this:

```
event: message
data: {"subtype": "init", ...}

event: message
data: {"content": [...], ...}

event: message
data: {"subtype": "success", ...}

event: done
data:
```

Lena can drop the timer and finish when `event: done` arrives.